The `code_execution_20250825` tool type is the base on which the two newer versions of the Claude API code execution tool are built. It gives Claude Bash commands and file operations in a sandboxed container, and it behaves the same way on every supported model, Claude Haiku 4.5 included. It lacks REPL state persistence and programmatic tool calling (sandboxed code calling the request's other tools), both of which arrive with `code_execution_20260120`.